**Counting cached tokens and web searches in Claude API usage data (Python)**

The total number of tokens cached for reuse takes an addition, because the Messages Usage API splits it into `ephemeral_5m_input_tokens` and `ephemeral_1h_input_tokens`, both nested under `cache_creation`. The number of web searches is nested as well, at `server_tool_use.web_search_requests`. This loop accumulates both over one time bucket from the response's `data` list:

```python
bucket_cache_creation = bucket_web_searches = 0
for result in bucket["results"]:
    cache_creation = result.get("cache_creation", {})
    bucket_cache_creation += cache_creation.get("ephemeral_1h_input_tokens", 0)
    bucket_cache_creation += cache_creation.get("ephemeral_5m_input_tokens", 0)
    bucket_web_searches += result.get("server_tool_use", {}).get("web_search_requests", 0)
```